Scite relies on a ranking model that works behind the scenes, according to its Claude marketplace listing. The listing describes the model as proprietary and citation-based, and says that it prioritizes trustworthy, validated research. The stated aim of this ranking is to help Scite's users move beyond claims to evidence.